**Q: How do new Claude releases affect Shortcut's roadmap?**

Anthropic's case study says that each Claude model upgrade delivered measurable gains for Shortcut, the AI spreadsheet tool from Fundamental Research Labs, without requiring engineering work. The example it quantifies is Claude Opus 4.6, which raised the company's spreadsheet benchmark score from 7.29 to 8.08 out of 10 with no prompt changes. For Nico Christie, who leads Shortcut, that pattern shapes how the team thinks about its roadmap: as Claude's capabilities improve, so does what Shortcut can offer its users.